The `whiteboard_file` family of classic Zoom OAuth scopes has four members in the reference of the partner-built Zoom plugin for Claude, and it splits downloading from uploading. `whiteboard_file:read` and `whiteboard_file:read:admin` are each associated with Download Imported Whiteboard File. `whiteboard_file:write` and `whiteboard_file:write:admin` are each associated with Upload file for whiteboard import. Every scope in the family carries exactly one API.